**Q: Zoom Video SDK, Android, token invalid, join fails. Where do I look?**

Begin with how the token was issued. The Android troubleshooting guide in the Zoom plugin, a partner-built Claude plugin in Anthropic's knowledge-work-plugins repository, says to verify that your backend issued the token using the correct Video SDK key and secret.

After the credentials, the guide has you confirm three more things: the session name, the role claims and the expiration window. In practice, check that the session name is the right one, that the role claims are what you intended, and that the token's expiration window has not passed. The guide groups an invalid token and a failed join under one heading, so the same checks apply to both symptoms.